**An access token that outlives its connection**

If an access token still works after its Claude Platform OAuth (beta) connection ended, check which scope the customer approved. This is possible for connections made with the older billing scope, where the token might last until its expiry. The same connections also survive when their access token is passed as the revocation endpoint's `token` parameter, because only that token dies; `connection_id` or `user_profile_id` is needed to end them. The scope behind both quirks is `org:billing_attribution`, which is deprecated in favor of `billing:attribution`.